**Accepted by the API, but better sent one response later**

A background job finishes just as a response comes back paused with an MCP connector or server tool call still unrun. The Claude Messages API would take the job's late result right then. Even so, `claude-opus-5-6` or another model with async tools support might mistake it for part of the other tool's output, mention that to the user, and keep waiting. The safer sequence is to resend the paused response alone, with nothing from the `user` role after it, and deliver the async call's outcome once an unpaused response arrives. This applies when `stop_reason` is `pause_turn`.